**Do I click Test setup right after the Claude Console shows me the EFS setup file, or wait for our cloud team?**

Wait for them. For Enterprise Frontier Safeguards (EFS, in beta) customer-owned storage on Amazon S3, the order is:

1. Open the **Connect storage** dialog, enter your bucket's details, and stop at **Create in AWS**.
2. Save the setup file and the commands that come with it.
3. Send both the file and the commands to whoever runs them in AWS.
4. Click **Test setup** once that person tells you they've finished.

Don't skip the second step. After **Test setup** passes, the Claude Console stops showing the file and its commands, so the copy you saved is the one you'll have to refer to afterward.